**Which model or workspace is driving the bill on Claude Platform on AWS?**

AWS Marketplace manages invoicing for Claude Platform on AWS, and AWS Cost Explorer shows an aggregated line item for Claude Consumption Units (CCU). To attribute spending to a particular model or workspace, sign in to the Claude Console and open **Cost**. If the breakdown reveals a workspace that should be held to a monthly amount, someone with the Admin role can set that limit, or one for the whole organization, on **Spend limits**.